**Q: What happens in the Claude and MongoDB RAG cookbook if an article's text is empty or only spaces? Does it still get sent to VoyageAI?**

It is never sent. The Python helper `get_embedding` in the March 2024 Claude Cookbook notebook checks for blank input first. When `text.strip()` leaves nothing, the function prints "Attempted to get embedding for empty text." and returns an empty list before reaching the VoyageAI call:

```python
def get_embedding(text: str) -> list[float]:
    if not text.strip():
        print("Attempted to get embedding for empty text.")
        return []
    embedding = vo.embed(text, model="voyage-large-2", input_type="document")
    return embedding.embeddings[0]
```

In this code, `vo` is the `voyageai.Client` instance. Because of the `strip()` call, whitespace-only strings count as empty too.